**A workflow that should never start by itself**

Aisha wrote a set of steps that publishes her mobile app's build to testers. She wants them handy in Claude Code, but only when she asks by name, not because a conversation happened to mention releases.

Her steps are a skill, a markdown file of instructions, and by default Claude can load a skill automatically when it matches the task. One frontmatter setting makes the skill user-only:

```yaml
disable-model-invocation: true
```

With this set, nothing from the skill loads until Aisha invokes it with `/<name>`. Even the description stays out of Claude's context, so the cost is zero until invocation. The setting is recommended for skills with side effects, such as publishing a build, because it saves context and ensures that they run only when the user names them.